History search in Claude Code is opened with Ctrl+R in standard mode. With vim mode active (set through Editor mode in `/config`), there is a single-key route to the same search from NORMAL mode: the slash key, `/`. The help menu is also one keystroke away in NORMAL mode, where the question mark key, `?`, brings it up.